A vendor sells a fleet-maintenance assistant to trucking companies that run on different clouds: some on Amazon's, some on Google's, some on Microsoft's. Claude calls a `schedule_service` function that fails when mileage is not a number. The developer fears that enforced argument types might exist only when calling Anthropic directly.

Strict tool use, which makes Claude's tool inputs follow a JSON Schema when the tool definition sets `strict: true`, is available through the Messages API on these platforms:

- Claude API
- Amazon Bedrock
- Amazon Bedrock (bedrock-runtime)
- Claude Platform on AWS
- Claude Models on Google Cloud (Anthropic managed)
- Claude Models on Google Cloud (Google managed)
- Microsoft Foundry

The feature's status is stable on each of them. The developer can declare mileage as an `integer` in the tool's `input_schema` and mark `schedule_service` as strict on whichever listed platform a customer uses.